An ID does not exist until its resource has been created, which makes it awkward to write a Claude API deployment, its agent and its environment all at once. File paths solve this. The deployment says `agent: ../agents/reviewer.md` and `environment_id: ../environments/cloud.yaml`, each relative to the deployment file. The resources are then created in dependency order, and the request carries `{type: agent, id, version}` for the agent and a plain ID for the environment. `ant apply` (`ant` CLI 1.30.0 or later) performs the ordering and the substitution.